The cold-start-interview skill, which runs one-time setup for the legal-clinic plugin in Anthropic's claude-for-legal GitHub repository, tells Claude to perform an install scope check before orientation. When the working directory is inside a project rather than the user's home directory, Claude says once that the plugin may be project-scoped and able to read only files in that directory. It then asks for confirmation before proceeding: continue with project scope and move files into that folder, or pause to reinstall user-scoped as QUICKSTART.md describes. If the working directory is the home directory, the check is skipped silently.